**Q: I have a model grade my RAG answers and return its verdict in XML. Can I count on that always parsing?**

Not always. The recorded summary-indexing run in the July 2024 Claude Cookbook "Retrieval augmented generation" guide, with Claude 3.5 Sonnet as judge, logged this error:

```
ERROR:root:XML parsing error: mismatched tag: line 9, column 2
```

It appeared on question 13 of 100. For that question, the text inside the judge's `<explanation>` element quoted literal `<thinking>` and `<answer>` tags, because the topic was combining XML tags with chain of thought reasoning. The error did not halt the run: the evaluation carried on with question 14.